After archiving a registered external OIDC identity provider on the Claude API, a caller can read `archived_at` and `archived_by_actor_id` from the 200 response. Matching pairs appear for creation (`created_at`, `created_by_actor_id`) and update (`updated_at`, `updated_by_actor_id`). The body also carries `id`, `name`, `issuer_url`, `check_jti`, `max_jwt_lifetime_seconds`, `jwks`, `jwks_polling_disabled_at` and `poll_status`. Its `type` field reads `"federation_issuer"`, and it is the success response of the beta Archive Federation Issuer endpoint.